A developer building a study aid for physiotherapy students wants Claude, on Google Cloud's Vertex AI, to look things up on one website only. Her workaround is a line in the prompt asking politely for results from nih.gov, and she would prefer a real setting.

Claude's built-in web search tool has one: the `allowed_domains` field limits searches to specific domains. It goes in the same Python schema that enables the tool, next to the required `type`, `name` and `max_uses` fields, and takes a list of domain names:

```python
web_search_schema = {
    "type": "web_search_20250305",
    "name": "web_search",
    "max_uses": 5,
    "allowed_domains": ["nih.gov"]
}
```

With this schema in her tools list, Claude searches only nih.gov, and `max_uses` still limits it to five searches. She can remove the polite request from her prompt.